The Claude Code plugin for Anthropic's commerce agent blueprint is available in the blueprint's own repository. A team uses it to take the blueprint, together with whichever reference implementation the team has chosen, and start building in Claude Code. The blueprint itself is Anthropic's forkable collection of consumer and merchant agents for commerce companies.